`"budget": null` is a one-way operation in Claude Managed Agents (beta `managed-agents-2026-04-01`). Posted to `/v1/sessions/$SESSION_ID`, it removes the session's hard spend cap entirely, and a removed budget can never be re-added. A developer who wants more room but still wants a limit should raise `max_list_cost` instead, to a figure above the consumed list cost. This body does that, setting $40.00 in cents:

```json
{ "budget": { "type": "limit", "max_list_cost": { "amount": "4000", "currency": "USD" } } }
```